# Troubleshooting Agents Built on the Async Multi-Agent Orchestration Recipe

These entries apply to Python code based on the Claude Cookbook's async multi-agent orchestration recipe, where `run_agent` drives each agent and a shared `Hub` object holds inboxes and statuses.

**An agent wrote to a teammate, but nothing arrived.** Plain text in an agent's turn goes nowhere. The `send_message` tool is the only route to other agents. It requires `recipient_ids`, an array of strings with at least one item, and `content`, a string. A correctly sent message shows up appended to the recipient's next tool result.

**The send result contains `unknown: [...]`.** `Hub.post(sender, recipients, content)` skips any ID that was never registered and returns only the IDs it delivered to. Registered recipients still get `{"from": sender, "content": content}` in their inbox and have their event set. Compare the unknown names with those passed to `hub.register`.

**The log shows `woke: 60s timeout`.** No message came during a `wait_for_message` call. The wait is bounded:

```python
await asyncio.wait_for(hub.event[name].wait(), timeout=60)
```

The agent's status reads `"idling"` during the wait and returns to `"active"` afterward. A successful wake reports `woke: new messages`.

**`RuntimeError: unexpected stop_reason`.** The loop accepts two stop reasons. `end_turn` marks the agent `"done"` and returns its text, and `tool_use` continues the loop. Every other value raises.

**Status is `"crashed"`.** Some exception escaped the loop. `run_agent` records the status and re-raises, so the original error reaches whoever awaits the agent.

**The answer is `[lead hit max_turns=20]`.** The agent used all of its turns; `max_turns` defaults to 20. Its status is `"done"` in this case too, so read the returned string to distinguish it from a normal finish.